**Two of my services return `status: "running"` tool results. One uses `thread`, one doesn't. Is their retention the same?**

It differs, and the thread is the deciding factor. Async tools on the Claude Messages API are the wait tool and tool results with `status: "running"`. In the service without a message thread, they add no storage of their own and are eligible for zero data retention (Legacy ZDR and the beta Enterprise Frontier Safeguards, EFS ZDR).

In the service that passes `thread`, the thread's own retention applies to the whole conversation, including calls still running, and message threads aren't ZDR eligible. Thread contents are deleted no more than 1 hour after the thread's last use.

On HIPAA readiness the two services match: async tools are not HIPAA eligible either way.